**Newcomer question: the update call gives me back a `BetaFederationRule`. What does that object actually represent?**

A `BetaFederationRule`, which the Claude API's beta Update Federation Rule endpoint returns, is an authorization rule that binds an external OIDC identity to Anthropic. The rule evaluates its match conditions and mints an OAuth access token for the resolved target, which is currently always a service account. Each minted token is scoped to a single workspace where the rule is enabled. When the rule is enabled for more than one workspace, the caller chooses the workspace at exchange time, so even a rule that spans many workspaces produces tokens for one workspace each.